**Which component logs what in a Claude Platform MCP tunnel? I keep grepping cloudflared for TLS errors and finding nothing.**

Certificate rejections are written by the proxy, which explains the empty search. MCP tunnels on Claude Platform (research preview) can fail at three layers, diagnosed in this order:

- **Connection to the tunnel edge:** check the cloudflared logs first.
- **Inner TLS from Anthropic to your proxy:** the proxy logs `tls handshake failed` when Anthropic rejects its certificate.
- **IP validation toward the upstream MCP server:** the proxy logs `IP validation failed` when the upstream address is outside the allowed ranges, which default to RFC1918.

Use cloudflared's output when the tunnel won't connect, and search the proxy's output for the other two messages.